# Four safeguards in Claude Code, compared

Claude Code 2.1.261, 2.1.265 and 2.1.267 each adjusted how the tool handles a risky or outdated situation. The responses differ: one withholds approval, one prompts, one flags and one warns.

| Situation | Release | Response |
|---|---|---|
| A link packs content into a public diagram renderer's URL | 2.1.261 | Auto mode withholds automatic approval unless the user asked for it |
| `rm -rf` on positional parameters or inside a double-quoted `sh -c` script | 2.1.261 | The dangerous-`rm` safety prompt appears |
| The Artifact tool reads an artifact written by someone else | 2.1.265 | The summary flags embedded instructions |
| A self-hosted runner session still clones through the legacy git proxy | 2.1.267 | A warning is printed |

The diagram rule rests on a reclassification. Auto mode now counts such a link as an upload to the renderer's site, which is why it stopped being auto-approved. An explicit request from the user is the exception.

The `rm` change widened an existing check. The safety prompt for dangerous `rm` commands was already there, and 2.1.261 taught it to catch the two additional forms.

For artifacts, authorship is the deciding condition. When the page comes from another author, the Artifact tool's summary handles it as untrusted content, pointing out any instructions in the page rather than relaying them.

The last row concerns the self-hosted runner's `--use-anthropic-git-proxy` option. From 2.1.267 the option is reported to the server when the runner registers, and the warning is printed for each session that still clones through the legacy git proxy.